# Administrator's Checklist for Claude Code 2.1.299

Organizations that run Claude Code, Anthropic's agentic coding tool, with managed settings, a gateway or self-hosted runners can review these points from version 2.1.299.

1. **Runner shutdown.** The `claude self-hosted-runner orchestrator` command accepts a new `--shutdown-drain-sec` flag. When the orchestrator receives SIGTERM, it stops polling and allows the poll in flight and any running spawn hooks up to that number of seconds to finish.

2. **Attribution behind a gateway.** Sessions behind a Claude apps gateway now carry an added field in the attribution block. Setting `CLAUDE_CODE_ATTRIBUTION_HEADER=0` removes the block. For Claude Desktop's Code tab, that setting goes in the `env` of the gateway's `code` policy.

3. **HTTP redirects.** Requests to claude.ai's connector proxy and to Anthropic-hosted MCP servers no longer follow redirects, while redirects issued by a connector's own server are unaffected. In cloud and self-hosted runner sessions, MCP requests also stopped following redirects from the session's MCP proxy.

4. **Mods installed by managed settings.** Mods, which extend Claude Code through hooks, have two new APIs when managed settings install them. In a `prompt.submit` hook, `$.prompt.media` gives access to the bytes of an attached image or document. A call to `$.session.identity()` tells the mod how the session is signed in. The session's organization and email are included when managed `forceLoginOrgUUID` lists that organization.